A Python help-desk agent saves Claude's replies so that it can pick up a ticket after a failure. On restart, the Claude API rejects the request. The saved list shows an assistant message asking to look up an order, with nothing after it that answers the lookup.

A continued tool-use turn has two halves: the assistant turn requesting the tool, and a user turn holding the matching `tool_result`. The API rejects a history that lacks the tool-result half.

With the Python SDK's beta tool runner (`client.beta.messages.tool_runner(...)` and `stream=True`), the mirrored history needs both. The first half comes from `stream.get_final_message()`. After confirming that `stop_reason` is `tool_use` or `pause_turn`, the second half comes from `runner.generate_tool_call_response()`, appended when it is not `None`. A turn ending in `pause_turn` has no such response, so nothing is appended there. A new runner can then start from the complete list.